REVIEW.md in anthropics/anthropic-sdk-python lists repository-specific items that reviewers should not report. One is a platform client constructor argument left out of `copy()` when `__init__` only uses it to derive another argument, such as `base_url`. Another is `Args:` in an `__init__` docstring that repeats the `__init__` of the async twin, the class's asynchronous counterpart. A third is `from anthropic` in a docstring's example code.